**Which model a role-based teammate runs when you don't specify one**

If you ask Claude to spawn a teammate from a subagent definition and leave the model unmentioned, Claude Code takes the model from that definition. This holds whether the teammate runs in-process or in a split pane, the two display modes of Claude Code agent teams. The value comes from the definition's `model` field, which applies only when the spawn prompt names no model. Teammates are the independent Claude Code instances that a lead session spawns, and using them requires enabling the experimental feature with `CLAUDE_CODE_EXPERIMENTAL_AGENT_TEAMS=1`.